**Three ways to shorten a chat, ranked by cache damage**

*Quick one: client trimming, context editing, compaction. Which hurts Claude API prompt caching most?*

Trimming on the client every turn is the costly one, because each trim alters what was already sent and the prompt cache restarts on every turn. Context editing, which clears older content on the server, restarts the cache only at the moments it clears. Server-side compaction does so only when it summarizes. All three can cause restarts; the difference is how often. With context editing, clear enough at once that each restart pays for itself, and check on your eval that recall holds up.